**Q: We have a Claude Console organization. Since the Connectors API lives on api.anthropic.com, we can use it to check connector request blocks, right?**

No. The Connectors API is in beta and available to Claude Enterprise organizations only, so a Claude Platform (Claude Console) organization cannot use it. It is also unavailable to organizations with HIPAA readiness enabled.

These limits cover Get Connector Request Block (`GET /v1/organizations/connector_request_blocks/{directory_connector_id}`), the endpoint that retrieves the block stopping an organization's members from asking for one directory connector. An eligible Claude Enterprise organization calls that endpoint with the beta header `anthropic-beta: ce-connectors-2026-09-16`, and a request lacking the header returns `404`.